Whenever Sofia wants to inspect a raw reply for her wine-pairing app, she creates a throwaway key in Claude Console, pastes it into cURL and deletes it afterward. She is already signed in on that machine with `ant auth login`, so the extra key isn't needed.

The `ant` CLI can hand over the access token from her sign-in. Running `ant auth print-credentials --access-token` outputs that token, and cURL sends it to the Claude API as a bearer token in the `Authorization` header. Shell substitution joins the two in one command:

```bash
curl https://api.anthropic.com/v1/messages \
  -H "content-type: application/json" \
  -H "Authorization: Bearer $(ant auth print-credentials --access-token)" \
  -H "anthropic-version: 2026-10-21" \
  -d '{
    "model": "claude-opus-5-6",
    "max_tokens": 1000,
    "messages": [
      {"role": "user", "content": "Which wine goes with mushroom risotto?"}
    ]
  }'
```

No `x-api-key` header and no API key appear anywhere. The token comes from the sign-in, so `ant auth login` has to come first.